# Local server versus deployed host in the Chat SDK × Managed Agents quickstart

The browser research analyst in `managed-agents/chat-sdk` (repository `anthropics/claude-quickstarts`) keeps its four `/api` routes in a single Hono app, `src/app.ts`, whose imports are all Web-standard. The routes stay the same wherever they run, but several things around them differ.

| Concern | Local Node server | Deployed host |
|---|---|---|
| Host | `src/main.ts`, mounting `api` | Anything that runs a fetch handler, mounting `deployedApi()` |
| Page | Built on request | Served statically, using the esbuild recipe from `bundleApp` in `src/main.ts`, including the `process.env.NODE_ENV` define that React depends on |
| Anthropic auth | `ANTHROPIC_API_KEY` in `.env`, or one `ant auth login` with the key omitted, as the SDK discovers CLI credentials | `ANTHROPIC_API_KEY` as a platform env var or secret |
| Long `/api/chat` response | Nothing in between; `requestTimeout: 0` turns off Node's request timeout, and socket inactivity timeout is off by default | A reverse proxy or load balancer reaps a quiet response at its default, often 60 seconds, so raise its idle/read timeout for this route |

Token previews depend on the organization rather than the host: they belong to the 2026-07-01 Managed Agents update, and the organization must have it.

Two pieces of state are per-instance, which shows once a host runs several instances. The activity feed, the live list of tool calls, fans out in-process in `src/activity.ts`. If `/api/activity` reaches a different instance than the turn's `/api/chat`, the feed is empty for that turn, a cosmetic fault that leaves the chat unaffected.

Message deduplication sits in `createMemoryState()`, so duplicate deliveries of one message ID could each start a turn. The browser's `useChat` client sends each message once, which confines the problem to setups that add retries or a second surface. `createRedisState()` fixes it.